A graduate student packaging a media program under GPLv3 has a folder full of files and can't tell which belong in the code release. Some describe interfaces, some are libraries the program loads at run time, and some are produced automatically on every build.

GPLv3, which `THIRD_PARTY_NOTICES.md` in the anthropics/skills repository reproduces for FFmpeg 7.0.2, calls the code needed to generate, install, run and modify object code the "Corresponding Source". It includes interface definition files associated with the work's source files. It also includes the source code for shared libraries and dynamically linked subprograms that the work is specifically designed to require, such as through intimate data communication or control flow.

The generated files can stay out, because anything users can regenerate automatically from other parts of the Corresponding Source need not be included. For a work already in source code form, the Corresponding Source is that same work.